**The Create Session request body on AWS and Google Cloud**

`agent`, `environment_id`, `initial_events` and `title` make up the JSON body in the Claude Platform on AWS and Google Cloud (Anthropic managed) examples for Create Session, the beta Claude Managed Agents endpoint. An ID string in `agent` pins the agent's latest version for the session, and `environment_id` selects the environment defining the container configuration.

```json
{
  "agent": "agent_011CZkYpogX7uDKUyvBTophP",
  "environment_id": "env_011CZkZ9X2dpNyB7HsEFoRfW",
  "initial_events": [
    {"content": [{"text": "Where is my order #1234?", "type": "text"}], "type": "user.message"}
  ],
  "title": "Order #1234 inquiry"
}
```